**The two modes of `prefix_mismatch_behavior`**

`prefix_mismatch_behavior` takes one of two modes on the Claude API: `"error"` or `"drop_block"`. It relates to the prefix check of preserved thinking, the test of whether the conversation before a replayed `thinking` block is unchanged. The way model switches treat those blocks was observed under each mode, using four models: `claude-opus-5`, `claude-opus-5-5`, `claude-fable-5` and `claude-fable-5-1`. As of 2026-09-03, a switch returns 200 whichever mode is in use.